Air-gapped by default, free of telemetry, and never phoning home: those three properties are claimed together under the heading "Fully local" for a plugin that gives Claude memory lasting across sessions. The claims come from the plugin's own listing on the claude.com marketplace, where the plugin is named Perseus Vault — Persistent Memory for Claude.